A product architect at a collaboration-software company was weighing whether AI agents needed a separate layer of context built just for them. Asana faced the same choice when it started building agents, and it decided against adding new context structures for AI. Its agents would instead operate inside the existing Work Graph model, which maps tasks, projects, goals, and conversations with defined owners, contributors, and dependencies. Under that decision, as Anthropic's article of September 29, 2026 describes it, agents would have defined roles, be assigned tasks, read and write messages, and show up in activity feeds next to human collaborators. Asana did not treat them identically to people, however: it added further safeguards on what agents can access and what they can share.